# Design note: administrator controls for Claude for Microsoft 365 in Claude for Government

Claude for Microsoft 365 is the add-in for Excel, Word, and PowerPoint. Claude for Government controls its behavior from **Sessions and access** on the **Config** page, in three layers.

## What members can do

The **Microsoft 365 features** card carries two switches, and both start on. **Attach files to chat** allows attaching by picking, dragging, or pasting a file. **Accept all edits** lets a member switch to the mode of that name, in which Claude makes most edits to the open file without asking. The second switch has a dependent: turning it off also turns off **Skip all permissions**.

## Which files Claude works on

**File access rules (Microsoft 365)** act on Microsoft Purview sensitivity labels. A rule blocks Claude on files with chosen labels, or blocks attaching them, and takes one of two forms: **Block** matching files, or **Allow only matching files**. No rules exist by default. A member on a blocked file sees "Claude is unavailable for this document".

An unreadable label is handled as a block. If the add-in cannot read a file's label, the file counts as blocked for every feature that has a rule covering it.

## What goes out with each request

**Request headers (Claude for Microsoft 365)** defines extra headers that the add-in sends with each request to Claude, and none are set by default. Two properties matter when planning values. Each member's add-in receives the headers, and the headers are hidden once the administrator saves them.